**Q: How can my code tell that a reply on a message thread never got saved server-side after a fallback kicked in?**

Look at `usage.iterations` in the response. An entry of the kind `fallback_message` means that a server-side fallback model wrote the reply. A Messages API message thread (beta, header `message-threads-2026-08-12`) keeps one model, so the API does not store a response that came from a fallback model.

Checking this yourself is useful because the API won't explain it later. A continue request whose `previous_message_id` points at an unstored turn returns a 404 `thread_not_found`, and that error gives no reason. When you see the entry, skip the continue request and send the full conversation, including that response and your next message, in a new create request that keeps the server-side fallback beta header.